**The SHA-256 fingerprint of a Claude apps gateway certificate**

The SHA-256 fingerprint identifies the TLS certificate of a Claude apps gateway, the self-hosted gateway that Claude Code signs in through. Administrators should publish the expected fingerprint alongside the gateway URL so developers have something to compare against. The `/login` prompt shows its first 16 characters as lowercase hexadecimal with no colons. This command prints the full fingerprint in that form from the certificate file `cert.pem`:

```bash
openssl x509 -noout -fingerprint -sha256 -in cert.pem | cut -d= -f2 | tr -d : | tr 'A-F' 'a-f'
```